A developer deciding who should manage Claude on Google Cloud can leave reasoning budgets out of the comparison. The model list and statuses come out equal on both sides: deprecated for Claude Sonnet 4.6 and Claude Opus 4.6, available for Claude Haiku 4.5 and Claude Opus 4.5. Those statuses refer to extended thinking, which a Messages API request turns on with `thinking.type: "enabled"` and `budget_tokens`. The two offerings that match are Claude Models on Google Cloud (Google managed) and Claude Models on Google Cloud (Anthropic managed).